**Saving your headcount rules for next time**

An assistant controller at an engineering consultancy has just spent a session teaching Claude how her firm labels staffing discrepancies and what it assumes each person costs. She has been pasting those notes from a text file every month.

Claude Cowork lets her keep them as a skill, a saved version of the task that runs with her standards. First she tells Claude her own rules, such as her break categories (the types of difference she tracks) and her loaded-cost assumptions. Then she prompts:

```
Make what we've done in this task so far into a skill called /headcount-recon.
```

She reviews the skill and saves it if Claude hasn't already. After a few minutes of conversation, `/headcount-recon` runs with her standards from then on.